**Desktop extension**

A desktop extension is a local MCP (Model Context Protocol) server packaged with MCPB, short for MCP Bundles. It runs on your own device inside Claude Desktop. Use one when Claude needs local tools without depending on the internet, or when you want a custom integration with an internal tool. A connector added by URL, in contrast, points to a remote server.